**Decision guide: Pitch builder, Meeting preparer, or Model builder?**

Anthropic has shipped ten pre-built agent reference architectures for financial services work. Each one takes the skills, tools, and data connections a particular workflow requires and packages them into a template. Three templates in the research and client coverage group produce a deliverable for a coverage team, and the deliverable is the simplest way to tell them apart.

**If the team needs a pitchbook for a client meeting,** the match is Pitch builder, which drafts pitchbooks for that purpose.

**If the team needs a target list or a run of comparables,** Pitch builder is again the match, since creating target lists and running comparables are part of its role.

**If a call is coming up and the team needs a brief,** Meeting preparer fits. It assembles briefs ahead of calls, covering clients as well as counterparties.

**If the team needs a financial model built,** Model builder is the template to use. It works from filings, data feeds, and analyst inputs.

**If an existing model has to be kept up,** Model builder still applies, because it maintains financial models as well as building them.

After choosing a template, a firm can adapt it. Anthropic's guide for the financial industry names three things that firms can customize the templates to: their modeling standards, their data sources, and their review steps. A firm adopting Model builder, for instance, could fit it to the modeling standards its analysts follow, and a firm adopting Pitch builder could fit it to its own data sources and review steps.